Two hours a month was the reporting time that one venture firm said its marketing team saved. The method starts with CSVs of results from the team's platforms; that data fills the reporting dashboard and feeds a shared summary of key insights, including month-over-month comparisons. The firm is Airtree, and the tool receiving the CSVs is Claude Cowork, which lets Claude work with files and complete tasks autonomously.